**Does the hillclimb renderer work out the winner from the scores, and does it find the baseline by looking for the id "baseline"?**

Neither. In the hillclimb/v2 `state.json` schema, the baseline is set by position: the first entry of the `variants` array (the versions being compared) is treated as the baseline. The winner is whichever variant id you put in `summary.best_variant`. Leave that field out and the last variant is assumed to be the winner.

```json
{
  "variants": [{ "id": "baseline" }, { "id": "v1" }, { "id": "v2" }],
  "summary": { "best_variant": "v1" }
}
```

In this fragment `v1` is the winner. Without the `summary` line, `v2` would be assumed, so set `best_variant` whenever an earlier round beat the final one.